The API keys page of the Developer Console, at platform.claude.com/settings/keys, lists Claude API keys. On December 4, 2024, Anthropic added two columns to it, **Last used at** and **Cost**. The same update added the ability to sort the page by any column, the two new ones included.